**Which browsers and apps show Claude's new look?**

I'm on Pro. I use Firefox on a Linux laptop, the desktop app on a Windows PC, and an Android phone. Where should I expect the redesign?

**Answer:** Both computers qualify, but the phone doesn't. The new look, in beta and rolling out gradually on Free, Pro, Max, and Ultra plans, works in recent versions of Chrome, Edge, and Firefox, and in Safari 26 or later on Mac. Among the desktop apps, it runs in Claude for Mac, and in Claude for Windows and Claude Desktop for Linux at version 6.0 or later, so check that your Windows app is at 6.0 or above. It isn't available in Claude for Android, and phone or iPad browsers don't get it either.